If a Claude Enterprise organization keeps its data outside the US, putting a new entry such as `acme/web` on a Claude Tag Bundle's repository list isn't possible for it. A Bundle's lists name the GitHub repositories that Claude can write to or only read from Slack. Such an organization is one of the organizations with restricted changes, all of which are barred from adding repositories, including through the beta Claude Tag API.